**Q: I adapted the Cookbook's scheduled repository reviewer, and Glob calls like `**/*.{py,md}` keep getting denied even though they stay inside the repo. Is that intended, and does it matter?**

It is how the recipe's hook behaves. The read-confinement `PreToolUse` hook in that Python Claude Agent SDK recipe denies Glob patterns that use brace expansion, such as `**/*.{py,md}`. Those denials land in the same `denials` count as root-anchored Read attempts.

It can matter, since every denial costs retries inside the turn budget set by `max_turns`, and exceeding that bound ends the run with an error result. If reviews of your repository rely on brace patterns, adapt the hook instead of letting it deny the pattern outright: expand the braces and run the same checks on each expansion.